A frontend developer is building an admin dashboard and wants each of her organization's notification destinations to carry a badge showing whether it is currently being sent anything. She needs to know how many cases the badge must handle.

The answer is two. In the Claude API's beta organization Webhooks API, the type `BetaOrganizationWebhookEndpointState` indicates whether deliveries are sent to an organization webhook endpoint. It is defined as:

```
BetaOrganizationWebhookEndpointState = "disabled" or "enabled"
```

The two values are the lowercase strings `"disabled"` and `"enabled"`, and the type lists no others. Her badge can map one label to each string, and that label tells the dashboard's users whether deliveries go to the endpoint. The type belongs to a beta API, which its `Beta` prefix reflects.